**Our MCP servers live on a private network and we don't open inbound ports. Is there any way for Claude to reach them?**

Yes, MCP tunnels on Claude Platform are built for this case. A tunnel lets Anthropic's back end reach MCP servers in your private network over an outbound-only connection. A connector named cloudflared runs inside your network and dials out to Cloudflare edge servers on port 7844. MCP requests then travel back to you over that open connection, so no inbound port is opened on your firewall.

The feature is in research preview, and you have to request access before you can try it. The request form is at https://claude.com/form/mcp-tunnels.